The owner of a wholesale stationery business has a supplier bill due soon. She wants to know when her collected sales money will next be settled, and what charges and limits apply if she asks for it on demand.

She is a Cashfree merchant, and the Cashfree connector for Claude lists six tools that bear on settlements:

- `get_next_settlement_date`
- `get_instant_settlement_rates`
- `get_on_demand_charges`
- `get_on_demand_daily_limit`
- `get_on_demand_eligible_funds`
- `get_on_demand_settlement_activation_status`

By their names, the tools retrieve the next settlement date, instant settlement rates, on-demand charges, the on-demand daily limit, the funds eligible on demand, and the activation status of on-demand settlement. All six begin with `get`. The connector's Claude marketplace listing names managing settlements as a task Claude can handle through it. After connecting Claude with Cashfree using "Add to Claude", she puts her questions in ordinary conversation.